**Can I set `server_timeout_minutes` on a batch request?**

*I'd like predictable pause points in my Claude Message Batch with Resumable Messages. Can I put a server timeout in each request?*

Batch requests can't set `server_timeout_minutes`, so leave it out. The same field is spelled `serverTimeoutMinutes` in the Java and PHP SDKs and `ServerTimeoutMinutes` in C# and Go.

Don't rely on the default as a cutoff either. When a batch request with Resumable Messages (beta, header `resumption-2026-10-08`) reaches the default server timeout, it might carry on running instead of stopping. If it does pause there, nothing special is required: resume it as you would any other pause, by sending its resumption token back in a new batch.